Nine tools let Claude work with diagnosis codes (ICD-10-CM) and procedure codes (ICD-10-PCS). Two are named for diagnosis searches, `search_diagnosis_by_code` and `search_diagnosis_by_description`, and two for procedure searches, `search_procedure_by_code` and `search_procedure_by_description`. Alongside these sit `get_hierarchy`, `get_by_category` and `get_by_body_system`, plus `lookup_code` and `validate_code`. All nine belong to the ICD-10 Codes Connector, listed in the Claude marketplace as the ICD-10 Codes plugin.